**We already handle routine item updates well. My understanding is that the monday.com AI Connector can also have an agent build automations and set up other agents. Correct?**

Yes. The monday.com listing in the Claude marketplace names four abilities that go beyond day-to-day work management. The monday.com AI Connector lets agents plan and build automations and multi-step workflows, and it lets them configure other monday.com agents, which are the two you mention. It also lets agents run and save reusable code actions. The fourth ability is answering questions using monday.com's official knowledge base.